One analyst at an insurance company has found clever ways to use AI, but nobody in other departments ever hears about them, and the training manager wants those ideas to travel. Anthropic's article on how Slack builds human-agent teams recommends a company-wide show-and-tell channel, reasoning that the fastest way to learn a new way of working is to watch a teammate do it. Its example is Salesforce, where employees share skills, debugging tips and workflow tricks in a channel called How I Slackbot. The channel is public by default and, by the count of Slack Chief Product Officer Jaime DeLanghe, has thousands of members. There, a trick from a sales process can end up reshaping an engineering process. The training manager can create one public place for the same kind of sharing.